**Why a cut connection may leave no token**

Picture a turn's first stream losing its connection halfway through Claude's answer. The client never reached the end of the response, and the end is the only place where a resumption token arrives. Resuming is therefore impossible for this request, and the streaming messages error recovery steps are the ones to follow. This limit belongs to Resumable Messages, which is in beta on Claude Platform.